A sales coordinator at an IT services shop wants a list of prospects nobody has touched for over a week. She guesses at a HubSpot property name with "last activity date" in it and cannot find it.

The business-pulse skill in Anthropic's Small Business plugin names the right field. To find deals gone cold, it calls `search_crm_objects` and filters for deals in an open stage whose `notes_last_updated` is more than 7 days ago. Despite its name, `notes_last_updated` is HubSpot's "Last Activity Date" on deals, according to the skill.

The skill also rules out two plausible guesses: there is no `hs_last_activity_date` property and no `hs_lastactivitydate` property. Both conditions of the filter matter for her list, so a closed deal with old activity is not counted as cold, and neither is an open deal updated three days ago.